A professor returns from ten days of fieldwork without having opened the Claude app. The news digest on her iPad Home Screen is stale and reads "Update in Claude."

Custom widgets in Claude for iOS (beta on Pro, Max, and Ultra) need the app opened at least once a week if they use a connected app, Claude, or location, or get their content from a scheduled task or a chat. After about seven days without the app, such a widget can stop getting new content and say "Update in Claude." A widget also stops reading location after seven days.

A scheduled task behaves differently: it keeps running until it is deleted, and each run counts toward usage limits. Going forward, she should open the Claude app weekly, and delete the task if she no longer wants the digest.